The founder of a small game studio finds his launch trailer gone from a video site and wants to fire back a formal dispute within the hour. Running `/ip-legal:takedown --counter`, from the ip-legal plugin in Anthropic's claude-for-legal repository, does not begin with a draft. The takedown skill has Claude confirm four predicates before drafting a DMCA counter-notice.

First, the content came down in response to a §512 notice, not a terms-of-service action by the host. Second, the user has a good-faith belief that the material was removed by mistake or misidentification. Third, the user is prepared to consent to federal court jurisdiction in the original sender's district, or to designate one if outside the US. Fourth, the decision was made deliberately, "not in reaction, not without attorney input." The founder's one-hour plan runs into that fourth condition.